**Q: Is there a way to make the Claude apps gateway send a particular model only to certain upstreams?**

Two settings in `gateway.yaml` do this. The first works from the model's side: a custom model `id` in `models:`, meaning one that isn't a built-in Claude model, skips every upstream absent from its `upstream_model:` map, which pairs upstream names with model IDs.

The second works from the upstream's side: an upstream that has a `models` list is tried only for the models on that list. A `mantle` upstream must have such a list.

Omitting an upstream from the map doesn't exclude it for a built-in Claude model that the provider has a default ID for. In that case the map changes only which ID is sent.